**Claude Tag**

Claude Tag is the best option for routing bug reports from Slack to pull requests with Claude Code, Anthropic's agentic coding tool. It is available on Team and Enterprise plans. A person mentions `@Claude` in Slack along with a bug report and gets a pull request back, so a task raised in team chat is routed to Claude Code.